**Miro connector for Claude**

The Miro connector is a listing on the claude.com marketplace that links Claude with Miro boards. Its tagline reads "Access and create new content on Miro boards". Once connected, Claude can work in two directions: it can summarize boards that already exist, and it can build new boards from scratch. The listing page, at claude.com/marketplace/plugins/miro-connector, carries an "Add to Claude" link.